An education company grades practice essays in bulk each night. Every request opens with the same long rubric and sample answers, followed by one student's essay. The developer notices that most of the input is this repeated opening, and she considers cutting the rubric down to save money.

She can keep it whole. The essays go through Claude's Message Batches API, which processes Messages API requests asynchronously at 50 percent of standard prices, and prompt caching can be used with it. Prompt caching stores a prompt prefix, the opening part of a prompt, for reuse. Caching a prefix shared across requests in a batch reduces cost and latency.

Her rubric and samples form the shared prefix, with the essay placed after them. Because batch requests can run concurrently and in any order, cache hits are best-effort, so her budget should not assume a hit on every request.